Hotel front-desk software exposes about 90 operations to an assistant: check-ins, room moves, folio charges, housekeeping requests. Each is defined with strict tool use. On Claude Sonnet 5.5, the developer wrote a pre-step that guesses the topic of each message and sends only a small group of tools, and a wrong guess leaves out the one that's needed.

The pre-step existed because Claude Sonnet 5.5 allows 20 strict tools in a request. Claude Sonnet 5.6 has higher schema complexity limits and allows 256 strict tools, so all 90 operations are within the count for a single request.

Two cautions apply to the move. With strict tool use, Claude Sonnet 5.6 returns a 400 error for most keywords outside JSON Schema, such as `nullable`. And the new tool list belongs in new conversations, because changing the tools before a returned thinking block causes a 400 error by default.